A brewery's recipe-scaling assistant moved from Claude Haiku 4.5 to Claude Haiku 5.5, and two things changed. The side panel that displayed the model's reasoning is blank. And the code that rewrites an earlier message whenever a brewer corrects the batch size no longer works with the reasoning it sends back.

The blank panel is the default: Claude Haiku 5.5 omits thinking text from responses. Setting `display: "summarized"` returns summaries for the panel to show.

The second symptom is preserved thinking, a breaking change for code written for Claude Haiku 4.5. Thinking blocks hold the model's reasoning, and an app replays them when it sends them back in later requests. On Claude Haiku 5.5, editing earlier turns invalidates those replayed blocks. The assistant should leave the history as it is and add the corrected batch size as a new message.